A solar-installer's quoting tool runs on Claude Models on Google Cloud (Anthropic managed). Its developer creates a second Google Cloud project for an experimental roof-survey assistant and budgets five minutes, expecting the new project to pick up the Claude setup that the first one already has.

On this platform, every Google Cloud project has an Anthropic organization of its own. The organization behind the quoting tool belongs to the first project, and the roof-survey project gets a different one. The account setup has to be repeated in the new project, starting from step 2, enabling the services.

The extra project is worth that work when people or services must not reach certain resources, because IAM (identity and access management) roles apply to every workspace in a project. If the aim is only to keep the two tools' resources apart, a second workspace in the original project does that.